Looking through the Claude API's tool types for one that forces schema-valid JSON turns up nothing, because schema enforcement is not a tool. It is an enhancement to the Messages API that applies to the response format, to tool parameter validation, or to both. The response side is set with `output_config.format` and is called JSON outputs. The tool side is set with `strict: true` and is called strict tool use. Together they go by the name structured outputs. Only responses that finish normally are guaranteed to be valid and parseable.